# Choosing how to attribute Claude Code usage, by kind of session

Organizations on a Claude Enterprise plan that are eligible for Project tags can see Claude Code usage grouped by claude.ai Project. The right way to name the Project depends on how the session runs.

**You are in a running local session.** Type `/project` followed by the Project's address or ID, and this session's usage is reported under it. A bare `/project` shows which Project is current. The command needs v2.1.345 or later, feature-flag fetching, a claude.ai sign-in, direct use of the Anthropic API, and `CLAUDE_CODE_ATTRIBUTION_HEADER` not set to `0`.

**You are launching a one-shot `claude -p` run, or teammates in split panes.** Put the Project's ID in the `CLAUDE_CODE_ATTRIBUTION_PROJECT` environment variable before Claude Code starts.

**You are in a cloud session.** The choice isn't yours: Claude Code sends only the Project that Anthropic's servers assign, and doing so takes v2.1.332 or later in the session's environment. When the sign-in, Anthropic API or `CLAUDE_CODE_ATTRIBUTION_HEADER` requirement isn't met, Claude Code might send no Project.

**Your traffic goes through a Claude apps gateway.** Reports can't break gateway usage down by Project. A billing group is the alternative, provided your administrator set `admin.billing_group_tag`: set the `attributionProject` setting to one of your identity provider (IdP) groups, with v2.1.327 or later on both the gateway and your machine. Two rules differ in this case. Claude Code doesn't check that the value is a Project ID, and the gateway receives the value even when `CLAUDE_CODE_ATTRIBUTION_HEADER` is `0`, removing it before it forwards the request.